**Where the time goes when Claude uses a tool**

Every tool call in the Claude API adds at least one round trip to producing an answer. For a long investigation the addition is worth paying. For a lightweight task with a trivial response, the overhead may be greater than the task, and tool use does not fit.

How visible the extra steps are depends on where the tool runs. With a client tool, the application sees each one: Claude emits a `tool_use` block, the application executes the operation, and a new request carries the `tool_result` back.

Server-executed tools move the steps out of sight. Web search (`web_search`), web fetch (`web_fetch`) and the code sandbox (`code_execution`) are operated by Anthropic, and the developer reads their output instead of producing it. Suppose a user asks how three cities' transit fares compare today. The application sends one request. On Anthropic's side, Claude looks up the first city, examines the results, decides that more is needed, and searches again, continuing until it has enough or reaches the loop's iteration limit. The application contributes nothing during this stretch and hears back only afterward. The `server_tool_use` blocks in the response show what ran.

It follows that counting outgoing requests understates the work. One request may contain several searches or several code executions, so an application log with a single entry does not imply a single tool call.

If the iteration limit is hit, the response has `stop_reason: "pause_turn"`, and re-sending the conversation with that response included lets Claude continue. A group of parallel calls that mixes a server tool with a client tool also brings the application back in before the server tool runs.